# Safety Case files and reviewer permissions in an EFS bucket

Under Enterprise Frontier Safeguards (EFS, in beta), Anthropic Human Review is always off, and reviewing Safety Cases is the job of the customer's own team. An organization that uses customer-owned storage, meaning a bucket in its own cloud account, can send Transcripts and Safety Cases to that bucket. Unlike Sealed Safety Data, these aren't sealed, so the team can read them.

## Layout

Safety Case files sit in a folder whose name is the Anthropic organization ID. Two typical paths are:

```text
<organization ID>/review-cases/<id>.json
<organization ID>/review-responses/<case_id>.json
```

## Permissions

Reviewing and responding call for different access inside that organization folder.

| Folder | To review | To respond, also |
| --- | --- | --- |
| `transcripts/` | List and read | |
| `review-cases/` | List and read | |
| `review-summaries/` | List and read | |
| `review-notices/` | List and read | |
| `review-responses/` | List and read | Create files |

A reviewer therefore reads from five folders, and a responder writes to one of them.

## Who grants the access

The setup file that you get from the Claude Console does not give your team any of these permissions. For a Google Cloud Storage bucket, you grant them yourself in Google Cloud IAM. Keep the grants narrow: read access should reach only the five folders in the table, and create access should reach only `review-responses/`.